**How to go from an environment key to a first session in the OpenShell quickstart**

The NVIDIA OpenShell quickstart in anthropics/claude-quickstarts runs the tool calls of a Claude Managed Agents session in a policy-governed sandbox on your own machine. These steps assume `ant apply --yes .` has already created the agent and the self-hosted environment (a work queue that your machines claim sessions from) and written `claude-lock.json`.

1. Mint the environment key. In the Console, open Environments, then `quickstart-self-hosted-sandbox-openshell-env`, then Keys. Run `cp .env.example .env`, uncomment `ANTHROPIC_ENVIRONMENT_KEY=` and paste the key there. The quickstart's `openshell-sandbox` setup skill tells Claude that this is the one step it cannot do for the user.

2. Confirm the key without reading the file. This command prints a count, never the key:

```sh
grep -c '^ANTHROPIC_ENVIRONMENT_KEY=.' .env    # 1
```

A `0` means the line is still commented out or empty.

3. Run `./start.sh` and leave it running. It checks the OpenShell gateway (the local service that creates sandboxes), builds the `shs-openshell` image and starts the poller. Healthy output ends with `polling env=env_...`.

4. In a second terminal in the quickstart directory, read both IDs with `jq` and create the session, putting your message in `text`:

```sh
agent=$(jq -r '.resources["./agents/openshell-demo.md"].id' claude-lock.json)
environment=$(jq -r '.resources["./environments/self-hosted.yaml"].id' claude-lock.json)
session=$(ant beta:sessions create \
  --agent "$agent" \
  --environment-id "$environment" \
  --initial-event '{type: user.message, content: [{type: text, text: "..."}]}' \
  --transform id \
  --raw-output)
echo "$session"    # sesn_...
```

Note the `sesn_...` ID. It locates the session's sandbox through `openshell sandbox list --selector "session=$session" --names`.